Complete applications averaging 5,000+ lines, covering Python backends, JavaScript frontends and database schemas, are what Claude generates for one AI app-building platform, Anthropic's case study reports without naming the model version. Generating code is one of five core jobs Claude does there; the others are orchestrating multiple agents, debugging autonomously, testing visually and making architecture decisions. The platform is Emergent.